An update that carries only a `multiagent` block isn't accepted by every Claude Managed Agents (beta) agent. Some agents take an `agents.update()` only when it also sends a cleaned-up `tools` list, so enabling dynamic workflows and fixing the tool names must happen in one call. Either dropping the offending custom tool or giving it a new name satisfies the rule. The agents affected are those with a custom tool named `ant__...`, and the submitted `tools` may contain no `ant__` name.